Needing several workspaces is the one reason to give the successor of a legacy workspace key wider reach than the old key's workspace. That wider setting on Claude Platform is organization scope, and it obliges the integration to name a workspace in `anthropic-workspace-id` on each Claude API request. Without the header, the API returns a 400 `invalid_request_error`. In the Python SDK, one request sets it like this:

```python
client = Anthropic()  # reads ANTHROPIC_API_KEY

message = client.messages.create(
    model="claude-opus-5-6",
    max_tokens=1024,
    messages=[{"role": "user", "content": "Hello, Claude"}],
    extra_headers={"anthropic-workspace-id": "wrkspc_01AbCdEfGhJkLmNpQrStUvWx"},
)
```